**I want Claude's help researching a topic and roughing out a first draft on my own. I keep hearing about Claude Tag, Cowork and Claude Code, and honestly I can't tell which one is for that.**

Of those three, Cowork is the one best suited to personal research and drafting. It runs in claude.ai chat, it reaches outside systems through your personal OAuth connectors, and you are the only one who sees the work.

Claude Tag points the other way: it works in Slack channels with the team's admin-set service accounts, and everyone in the channel sees what it does. Claude Code shares Cowork's just-you visibility, but it lives in your terminal or IDE and is best for hands-on coding in your own checkout.